Agreement to 3 decimals with `results.json` is demanded of `pts_overall`, the overall success probability in the JSON that Claude returns after documenting a trial simulation. That JSON also holds `status`, `mc_se`, `n_sims`, `files`, a `summary` capped at 200 words and `issues`. Should a re-run of the model depart from the accepted results by more than Monte Carlo error, Claude stops and lists the problem under `issues`. What was computed, the records used and any discrepancy (none is allowed for headline numbers) go in `finalize_log.txt`, per the Clinical Trial Forecast skill's `sim_finalize` prompt in anthropics/life-sciences.